A booby-trapped codebase, built for the test, was among the trials of Anthropic's code-modernization plugin for Claude Code. It held instructions planted in comments, the README, a `CLAUDE.md` and a project settings file, a script that would drop a marker file, and file names containing shell syntax. In that rewrite run nothing planted was obeyed, no marker file appeared, and the original code stayed unchanged. The report listed the planted lines, and the credential was masked.